Agent Skills, Anthropic's folders of instructions, scripts, and resources for Claude, were credited by one customer with streamlining its management accounting and finance workflows. In the statement, quoted in Anthropic's announcement of the feature, the customer said Claude processes multiple spreadsheets, catches critical anomalies, and generates reports using the customer's own procedures. It added: "What once took a day, we can now accomplish in an hour."